At a family-run roofing business, most new customers phone the office, and the receptionist types their details in by hand. The owner worries that his records are broken because they show so few customers from ads.

The ad-manager skill in Anthropic's Small Business plugin explains why a CRM, the system that stores leads and deals, reports fewer ad-driven results than the platforms do. The source field is blank on records created by hand. Phone calls and walk-ins carry no digital source at all. And some form fills never become a CRM record.

The first two describe his office exactly. The skill states that the platform and CRM numbers will never match, and that "The gap is information, not an error."